**Wait, under HIPAA readiness Anthropic can retain data? I thought it had to be stacked on top of ZDR to make sense.**

Retention is possible, and no stacking is required. On the Claude API, HIPAA readiness allows data to be retained with safeguards that protect protected health information (PHI). It is designed as an alternative to zero data retention (ZDR) for organizations handling PHI, so an organization with HIPAA readiness doesn't also need ZDR.

ZDR takes another approach: it prevents prompts and responses from being stored at rest after the API response is returned, except where needed to comply with law or combat misuse. The two cover different feature sets. Context editing and the tool search tool, for example, are ZDR eligible but not HIPAA eligible.